**A conversation on the first day of a Claude Fable 5.2 migration**

*Two engineers are moving a research agent from Claude Opus 5.5 to Claude Fable 5.2.*

**Mina:** `high` is already the default effort for Claude Fable 5.2 on the Claude API. Can we skip that setting?

**Tomas:** No, step one is to write `effort` as `high` explicitly. After that we run our evals at `medium` and `xhigh` too, because the amount of thinking at a given level can differ between models.

**Mina:** Then we start adding new prompt text?

**Tomas:** Reading comes first. We go through everything we're bringing along: system prompts, skills, agent files, memory files, notes and harness text. Whatever was designed for an earlier model gets deleted or tested.

**Mina:** And how do we find out what actually needs fixing?

**Tomas:** We run our longest agentic tasks and take notes. Does Claude Fable 5.2 quit before the job is finished? Does it request approvals that nobody required, or fall silent for a long stretch? Does it delegate more than the task calls for? On code, does it pile onto what exists when we wanted it restructured?

**Mina:** Suppose a run ends abruptly. How do I tell an early stop from a refusal?

**Tomas:** Check the response. Claude Fable 5.2 runs safety classifiers, and when one declines a request you get `stop_reason: "refusal"`. The category is in `stop_details.category`, so copy that value into the notes.